A product manager asks Claude Code to mock up a sales chart with placeholder numbers for a design review. She worries that a screenshot could circulate and someone might take the invented figures for real ones. She has also seen bar charts with cluttered labels at the ends of the bars.

Claude Code 2.1.336 updated the bundled dataviz skill, the charting skill that ships with Claude Code, on both points. The skill now marks charts drawn from made-up values as simulated, and it puts that mark on the chart itself, so the label is part of any screenshot of the whole chart. It also keeps a bar's end label to one number. Her placeholder chart, drawn with the dataviz skill, carries the simulated mark and shows a single number at the end of each labelled bar.